Which repositories are eligible for a Claude Tag Bundle? Each one has to belong to a connected GitHub organization, and the App installed there has to reach it. That App is Claude's GitHub App, the route by which Claude accesses repositories, and its installation decides what it reaches. Check both conditions before adding a repository through the Claude Tag API, which is in beta and available only to Claude Enterprise organizations.